Someone hunting for the audience, a scope, the access policy or a custom claim while setting up Okta for Claude API Workload Identity Federation should open the custom authorization server, whether it is the default server or a newly created one. A search for the Client ID, or for the way the workload authenticates as a client, leads to a different object. Those two items belong to the OIDC machine-to-machine service app integration, whose type Okta calls **API Services**.